An airline's support assistant runs under a Priority Tier commitment. Its analyst divides reported spending by reported tokens and gets an implausibly low cost per token, then suspects that rows are missing.

The two endpoints of Claude Platform's Usage and Cost Analytics API (beta) treat this traffic differently. Requests under a Priority Tier commitment appear on `GET /v1/organizations/analytics/usage` with `service_tier: "priority"`. On `GET /v1/organizations/analytics/cost`, the same requests add zero token cost. The commitment fee isn't in this data either.

The analyst's denominator therefore included priority tokens while the numerator had no token cost for them. Grouping the usage query by `service_tier` separates the priority rows, so the ratio can be computed on the remaining traffic. A figure for what the commitment itself costs has to come from outside these endpoints.